**Three outcomes for a message sent to a Zoom Team Chat bot**

Creating a meeting, getting user info, or sending a response: these are the three places a message can end up in one Zoom bot design. The first two go through the REST API and the third goes through Team Chat. The choice rests on the intent parsed from an LLM's response, after the message has arrived by webhook and been passed to Claude or GPT. This flow is the architecture of "AI-Powered Team Chat Bot with LLM Integration", a Zoom plugin use case in Anthropic's knowledge-work-plugins repository.